**Q: Said "you can force-push." Claude Code auto mode still blocked it. Why?**

You named the verb but not the dangerous detail. The auto mode classifier, the model that reviews actions in your place, does read your statements as approval and can clear a block, but the wording decides the outcome. State the action together with the specific thing that makes it risky. For a force push, that means naming the branch.

Some blocks stay regardless of wording. The classifier's precedence order determines which blocks your approval can reach. When a step won't clear, leave auto mode and answer the permission prompt yourself. In the CLI, Shift+Tab switches permission modes.